Technical setup, launch, enablement, and scaling adoption are the four phases into which a Claude Enterprise rollout is divided. An administrator who wants a walkthrough of these phases, from the initial technical work to growing adoption, should open the enterprise admin guide. Claude Academy lists it among the resources for planning a Claude Code rollout across an organization.